In the `ant` CLI, `beta:messages create` combined with `--beta interleaved-thinking-2025-05-14` sends a Claude API request for interleaved thinking (thinking between tool calls) in manual extended thinking mode. The body follows as YAML: `model`, `max_tokens`, a `thinking` block, a `tools` list and `messages`. Every tool entry has `name`, `description` and `input_schema`. On Claude Sonnet 4.6, used here, the header is deprecated.

```bash
ant beta:messages create --beta interleaved-thinking-2025-05-14 <<'YAML'
model: claude-sonnet-4-6
max_tokens: 16000
thinking:
  type: enabled
  budget_tokens: 10000
tools:
  - name: database_query
    description: Query the product database.
    input_schema:
      type: object
      properties:
        query:
          type: string
          description: The database query.
      required:
        - query
messages:
  - role: user
    content: "How many units of product A are in stock?"
YAML
```